An administrator may see a real email address in an answer from Claude in the Claude for Government admin portal even though Claude never received it. The service behind the Ask Claude panel swaps a stand-in for every email address, typed ones too, and displays the real one in the reply. The substitution covers email addresses only, so a person's name or an address written out in words reaches Claude exactly as entered.